Claude Mythos 5 access was widened in August 2026 according to a distinction Anthropic draws between using a model directly and receiving its results. Anthropic reasons that the riskiest behavior occurs when a user has direct access to a model, since a malicious actor can try to steer it toward harmful uses. If users can only receive specific outputs, such as a patch for a vulnerability or a security alert, the company considers that risk much lower. The changes it announced therefore expanded access to defensive results and kept guardrails around direct access.